**Maven, NuGet and Gradle compared under srt's Windows profile read grant**

The profile read grant in the Windows alpha of the Anthropic Sandbox Runtime (srt) leaves feed configuration readable so that private feeds can sign in from the sandbox; the same holds for npm's `.npmrc`, pip's `pip.ini` and `pip.conf`, and git's `.gitconfig` and `.config\git\config`. A sandboxed command can read any token in these files. The helper `windowsProfileReadEnv` returns variables that direct tools to them, but it covers the three build tools unevenly.

| | Readable file | Variable returned | Alternative |
| --- | --- | --- | --- |
| Maven | `%USERPROFILE%\.m2\settings.xml` | `MAVEN_ARGS` (Maven 3.9+) | `-s` on the command line for older Maven |
| NuGet | `%APPDATA%\NuGet\NuGet.Config` | none | `--configfile`, or a `NuGet.Config` in or above the project |
| Gradle | `%USERPROFILE%\.gradle\gradle.properties` | none | `ORG_GRADLE_PROJECT_<name>` or `-P` |

Gradle gets no variable because none names `gradle.properties` alone, and `GRADLE_USER_HOME` would move the caches too.

Maven's value has this form:

```
-s <settings.xml> -Dsettings.security=<settings-security.xml>
```

It carries no quotes, since `mvn` expands the variable unquoted. A path with whitespace or a character the launchers treat specially is given through its 8.3 names; if no such name is free of them, the variable is withheld and `srt-win profile status` explains why under `env_withheld`.

Maven also carries a particular warning. Both master password files, `settings-security.xml` and `settings-security4.xml`, are readable by design, which lets a sandboxed command decrypt the passwords in `settings.xml`.

To hide any of these files, list it in `credentials.files` or `filesystem.denyRead` for your own sessions, or exclude it from the grant for all sessions.